**Q: I'm new to this skill. What actually goes on the page my students get from `k12-check-for-understanding`?**

The student template in Anthropic's `k12-check-for-understanding` skill has a topic heading, a line for Name and Date, and one `<div class="item">` block per item. An item block holds the item number, the prompt, the figure and the answer choices, and nothing else.

Choices appear in a list lettered A to D:

```html
<ul class="choices">
  <li><strong>A.</strong> [Choice A]</li>
  <li><strong>B.</strong> [Choice B]</li>
  <!-- C, D likewise -->
</ul>
```

A constructed-response item, where the student writes an answer instead of choosing one, drops that list. A few `<div class="response-line"></div>` elements take its place and give the student room to write.